Omar, a mobile developer, suspects his Claude Code plugin is slow to load because of its many nested folders, a long list of extra directories in the manifest, and a bulky configuration. When Claude Code starts, it reads each enabled plugin's `.claude-plugin/plugin.json` manifest and discovers components in default and custom paths.

The `component-patterns.md` reference in the plugin-dev plugin's plugin-structure skill (anthropics/claude-plugins-official on GitHub) makes three performance recommendations. Avoid deep directory nesting, because it impacts discovery time. Minimize custom paths, such as these manifest entries, and use the defaults when possible:

```json
{
  "commands": [
    "./commands/ci",
    "./commands/deployment"
  ]
}
```

Keep configurations small, since large configs slow loading. Omar flattens his folders, drops custom paths he does not need, and trims his configuration.